**An MCP Server and Skills for MongoDB in one package**

Someone looking for an official way to use Claude with MongoDB will find an MCP Server and Skills combined in one plugin. That package is the MongoDB plugin, which the Claude plugin marketplace on claude.com describes as the official Claude plugin for MongoDB. The marketplace entry sums up the pairing with the short label "MCP Server + Skills".